**Someone wants to attach our API-managed Claude Tag Bundle to the whole Enterprise Grid. Will that affect my automation?**

It will stop most of it. An attachment to an Enterprise Grid as a whole, like one to a project, is unsupported by the Claude Tag API (beta, Claude Enterprise organizations only). Once the Bundle has one, changes to its instructions, repositories, plugins, credentials, and domain entries return `400` with `bundle_attachment_not_supported`. Deleting credentials is the single exception.

Diagnosing it later can be tricky. A Bundle target is the record of one Bundle attached to one Slack channel or workspace, and most unsupported attachments have no such record. A list of the Bundle's targets might therefore show nothing unusual. The blocked changes would need to be made in claude.ai.